Students who buy a course through Kwame's tutoring service finish checkout in their browser, then have to type "I paid" into their assistant before anything moves. His backend is a Model Context Protocol (MCP) server that uses URL mode elicitation, which sends users to an external page for steps that bypass the client.

The missing piece is the completion notification. SEP-1036, the MCP proposal created 2025-07-22, says that servers SHOULD send `notifications/elicitation/complete` when an out-of-band interaction started by URL mode elicitation is completed:

```json
{
  "jsonrpc": "2.0",
  "method": "notifications/elicitation/complete",
  "params": {
    "elicitationId": "550e8400-e29b-41d4-a716-446655440000"
  }
}
```

Kwame sends it after checkout ends, using the `elicitationId` from the original request, so that the client can react programmatically. Delivery is not guaranteed. Because SEP-1036 is preserved as a historical record of the accepted design, he should also check the current MCP specification.